**I already have a `report.html` from the last tuning round. Can I hand that over as the final one, or must it be rebuilt?**

Rebuild it. At the close of an eval hill-climb with `/claude-api hillclimb`, which iterates on a Claude-powered app against a fixed eval, the codebase is set to the version that won on test, `narrative.md` gets its last rewrite, and only then is `report.html` regenerated a final time. Use the full or lite builder, as in the loop's rounds: the full viewer offers transcripts, while lite offers trace files. This final `report.html` is where anyone wanting per-case detail should be sent, and the short text report written alongside it points there instead of repeating the cases.